A build engineer scripts Claude Code as a plain `-p` run on a machine with managed settings. A plugin he installed should have approved a tool call, but the call was denied, and he can find no mention of his plugin having been overruled.

He needs to open the debug log. The built-in `sec-default` mod stops a person's installed plugin from loosening a verdict on the `tool.check` permission event, and it normally reports a held verdict in both the transcript and the debug log. In a plain `-p` run, that notice appears in the debug log alone. For a deny rule it has this form:

```
The deny rule in your settings (<rule>) stands over <plugin>'s answer on this <tool> call (allowModsToOverrideDenyRules)
```

Only the notice's location differs. The call is still denied, or asked about, with its own message.